**Server-side prompt versioning in Claude Managed Agents**

Claude Managed Agents supports prompt versioning on the server. The Claude Cookbook's "Managed Agents tutorial: prompt versioning and rollback" (April 2026, by Mark Nowicki) creates v1, evaluates it against a labelled test set, ships v2, detects a regression, and rolls back by pinning sessions to version 1. It covers `agents.update`, version pinning on `sessions.create`, and where the review gate moves when prompts are not code.